`#zmmtg-root` is the element that the Zoom plugin's `build-zoom-meeting-sdk-app` skill (anthropics/knowledge-work-plugins) restyles when the Zoom Meeting SDK Client View toolbar falls off screen. The fix scales Zoom's UI down. The skill calls the `z-index` critical for single-page apps.

```css
#zmmtg-root {
  position: fixed !important;
  top: 0 !important;
  left: 0 !important;
  right: 0 !important;
  bottom: 0 !important;
  width: 100vw !important;
  height: 100vh !important;
  /* Critical for SPAs (React/Next/etc): ensure Zoom UI isn't behind your app shell/overlays. */
  z-index: 9999 !important;
  transform: scale(0.95) !important;
  transform-origin: top center !important;
}
```